**Getting the whole conversation into a text editor**

A graduate student wants to turn an afternoon of debugging with Claude Code into lab notes. So far she has dragged over one screenful at a time and pasted each piece into her editor. In fullscreen rendering, the research-preview mode enabled with `/tui fullscreen`, two keystrokes replace that routine.

First she presses `Ctrl+o`, which switches from the normal prompt to transcript mode, the view for reviewing a conversation. Then she presses `v`. Claude Code writes the conversation to a temporary file and opens that file in the editor named by the `$VISUAL` or `$EDITOR` environment variable. The order matters, since `v` is a transcript-mode key and she has to enter that mode before using it.